**Q: Inherited a repo whose CI pipeline runs `ant apply`. Never seen it before. What's it doing, and can I run it myself?**

`ant apply` is a command of the `ant` CLI, and it syncs Claude Managed Agents resources that are defined as version-controlled files. Two kinds are managed this way: agents (the persisted, versioned configuration of model, system prompt and tools) and environments (templates for provisioning the container where tools execute).

```
ant apply
```

You can run it by hand as well as from CI; both are normal ways to sync. Your predecessor followed the recommended setup, since agents and environments are relatively static resources that fit well in version control. Sessions aren't part of it. They're dynamic, and the application drives them through the SDK.